**Design note: where commands run in Claude Desktop for Claude for Government, and what to prepare**

Claude Desktop runs commands in two different places, and the preparation differs for each.

*On the device.* Code runs its commands with whatever software is installed on the machine. An administrator who prepares devices for Code users therefore has to make sure that the software their work calls for is present.

*In the app's virtual machine.* Cowork, and Advanced file analysis in Chat, run their commands inside a virtual machine that belongs to the app. Python is included there.

Both paths depend on components that the app downloads from `downloads.claude.ai`. The agent helper is common to Chat, Cowork and Code. The Cowork workspace is needed for Cowork tasks and for Advanced file analysis in Chat. The app retrieves either one whenever the device is missing the version it needs, so the download is not limited to the first launch. Both also ship inside the offline installer.

Tools and connectors then have destinations of their own, which the agency network has to permit:

- hosts that administrators add to the Allowed network hosts setting, such as package registries;
- the addresses of connectors configured on the Config page of the Claude for Government portal, with Microsoft 365 among them when that connector is set up;
- the telemetry collector, when the agency has set one.

The app supports sending its traffic through the network's proxy server. Where the proxy inspects TLS, the pre-rollout test on a pilot device should include a shell command that Claude runs, along with sign-in and sending a message.